**We're moving to a multiagent setup, and I'm wondering whether each agent's thread needs its own copy of the user's credentials. Do I have to wire those up one by one?**

You don't. In a multiagent session on Claude Managed Agents (beta), the credentials in the session's vaults apply to every thread. A vault is the set of credentials you registered for an end user, and you attach it once through `vault_ids` at session creation.

The piece that is per agent is the MCP server declaration. An agent authenticates with a vault credential when its own definition declares the matching MCP server, and MCP credentials are matched by `mcp_server_url`. If two agents in the session both need the same server, declare it in each agent's definition, and both authenticate using the credential from the attached vault.